Marcus, a startup's chief of staff, is about to buy Claude online for 25 colleagues. He has stalled at checkout because the company plans to move vendor payments from a card to its bank account later this year, and he fears that today's choice will be permanent.

It isn't. A new self-serve Claude Enterprise organization picks its payment method when it creates the organization, and the options are ACH bank transfer, credit card, or debit card. Afterward it can switch among those three at any time in **Organization settings > Billing**. Marcus can sign up with a card now and change to ACH when finance is ready. Before switching, he should know that auto-reload for credits isn't available with ACH payments, and that self-serve plans accept USD only.